**Is there an API call that gives me my organization's Claude spend in dollars, split up by category?**

Yes. The Claude API's beta organization analytics includes an endpoint named "Get Cost By Dimension." It is a GET request to this path:

```
GET /v1/organizations/analytics/cost
```

The endpoint returns cost in USD across a date range, so the figures cover a span of time that the range defines. Those figures are broken out by dimension, meaning that the cost is divided into rows according to attributes such as `cost_type` and `token_type`. Keep in mind that the endpoint is part of the beta API.